**Q: "Failed to start Claude's workspace", with "Checksum mismatch" under it, in Claude Desktop on third-party (3P). What does that mean?**

That pair of messages points to the VM workspace bundle, which the app downloads from `downloads.claude.ai`. When the download fails or the downloaded file doesn't pass verification, Claude Desktop on 3P shows **Couldn't download Claude's workspace** or **Failed to start Claude's workspace**, with the download error below it. That error can begin, for example, with:

- "Claude's workspace download was not the expected file"
- "Claude's workspace download could not be unpacked on this computer"
- "Checksum mismatch"
- "Download failed"
- "Request error"

To try again, start or open a task. On a Linux device with the offline package, these messages can instead mean a damaged file in the package.